ai-content-evidence-worthiness, a skill in the SEO Toolkit & AI Visibility - Automations.app plugin on the Claude marketplace, evaluates whether a page adds unique, verifiable information helpful to AI and human search. That description comes from the plugin's listing, which also names four inputs: the page draft, primary sources, original data and the audience task.